A Python notebook used by an astronomy club's web volunteer holds a `session` object for an agent working on the observation-log code. The cell that printed the creation response was cleared long ago, and the volunteer now needs the identifier of the mounted repository.

Claude Managed Agents (beta, `managed-agents-2026-04-01`) treats each mounted GitHub repository as a session resource with its own ID, and the Python SDK can list them again from the session ID alone:

```python
listed = client.beta.sessions.resources.list(session.id)
repo_resource_id = listed.data[0].id
print(repo_resource_id)  # "sesrsc_01ABC..."
```

The call returns an object whose `data` list holds the resources. Index `0` picks the first one, and its `id` begins with `sesrsc_`, as in `sesrsc_01ABC...`. That value is what an update, such as rotating the repository's authorization token, uses to identify the resource.